On whether data is used for model training, Anthropic's stated position is that permission is required: "We only use data to improve our models when you give permission." The company pairs this with two further claims, that its security standards are designed for institutional compliance needs and that Claude meets higher education institutions' compliance requirements for student data. All three appear on Anthropic's page about Claude for higher education.